**`allowManagedPermissionRulesOnly` leaves restricting session rules in place**

`allowManagedPermissionRulesOnly`, the managed Claude Code setting that limits permission rules from developers' files, does not remove `--disallowedTools` rules or the current session's `deny` and `ask` rules. They keep applying, including after Claude Code reloads settings mid-session. These rules only restrict, so they can't widen what the managed rules grant. Before v2.1.257, Claude Code dropped those command-line and session rules at the first settings reload.